# Mock interview: explaining a streaming tool runner in Python

*The candidate is shown this program for the Claude Python SDK. `calculate_sum` is a tool defined earlier with the `@beta_tool` decorator.*

```python
client = anthropic.Anthropic()

runner = client.beta.messages.tool_runner(
    model="claude-opus-5-6",
    max_tokens=1024,
    tools=[calculate_sum],
    messages=[{"role": "user", "content": "What is 15 + 27?"}],
    stream=True,
)

for message_stream in runner:
    for event in message_stream:
        print("event:", event)
    print("message:", message_stream.get_final_message())

print(runner.until_done())
```

**Interviewer:** What need does this code meet?

**Candidate:** Someone wants Claude's output on screen as it arrives and doesn't want to execute tool calls by hand. The tool runner is the beta SDK helper that runs tools when Claude calls them. Its streaming mode handles each turn's response incrementally.

**Interviewer:** What type is `message_stream`?

**Candidate:** A `BetaMessageStream`. The runner yields those because of `stream=True`.

**Interviewer:** Why are there two `for` loops?

**Candidate:** They walk different things. The outer loop advances one turn at a time, and a turn is a single API call. The inner loop reads the events belonging to that call's stream.

**Interviewer:** Suppose I want the turn as a whole and not in pieces.

**Candidate:** `get_final_message()` on the stream gives the accumulated message. Here it sits after the inner loop but inside the outer one, so a message is printed for every turn.

**Interviewer:** And the last line?

**Candidate:** It runs once, outside both loops, and prints the result of `runner.until_done()`. That method is called on the runner, whereas `get_final_message()` is called on a stream.

**Interviewer:** Is the nested shape special to Python?

**Candidate:** No. TypeScript, C#, Go, Java and Ruby all consume a streaming runner at the same two levels: a stream for each turn, then the events within it.